Inside Claude Code, the documentation search tool for Claude Platform carries a longer name than plain `search_docs`. Its full name also states which MCP server it comes from, so a tool from the Claude Platform docs MCP server can be told apart from a same-named tool of another server. The pattern begins with `mcp__` and continues with the server name, which for this server contains `claude-platform`. One full name that follows the pattern is `mcp__claude-platform-docs__search_docs`.